Suppose your organization is eligible for HIPAA-ready Claude API access, yet the option to turn it on is nowhere in your view of the Claude Console, or the settings page won't open for you. Hand the task to an organization admin, keeping in mind that the change can't be reversed. Admins who have the HIPAA management permission see the control on the Data privacy page (`platform.claude.com/data-controls/privacy`), where it takes the form of the **HIPAA compliance** card.